**Limiting spend outside the Messages API**

A translation agency builds its glossary-maintenance agent on Claude Managed Agents and wants to cap what a run can spend. Its developer once gave Claude Opus 5.6 a token countdown in a Messages API script and is looking for the same switch here, and in Claude Code too.

That countdown was a task budget: an advisory token total for an agentic loop, set in `output_config.task_budget`. It is a beta feature used through the Messages API with a supported model and the `task-budgets-2026-03-13` header. Three products don't offer it:

- Claude Code
- Cowork
- Claude Managed Agents

For the glossary agent, the way to cap spend in Claude Managed Agents is session budgets. The `task_budget` setting remains an option only for loops that the agency runs through the Messages API.